**Replying to `tool_use` when a server-side call has no result yet**

`tool_use` as the `stop_reason` keeps its usual meaning on the Claude Messages API even if the response also has an unfinished server tool or MCP connector call: answer all of its `tool_use` blocks in a single `user` message. With async tools, a first answer may have `status: "running"`, and outcomes of earlier async calls (late results) can join it. In this JSON message, `toolu_02` is new and `toolu_01` has finished:

```json
{
  "role": "user",
  "content": [
    { "type": "tool_result", "tool_use_id": "toolu_02", "status": "running", "content": "Build started" },
    { "type": "tool_result", "tool_use_id": "toolu_01", "content": "All tests passed" }
  ]
}
```